**An MCP tunnel we archived last week doesn't show up when I call `GET /v1/organizations/tunnels`. I assumed the list included everything. Where did it go?**

The list hides it by default. On this Anthropic Admin API endpoint, archived tunnels are excluded unless you ask for them. The optional boolean query parameter `include_archived` defaults to `false`; set it to true to include archived tunnels in the results:

```bash
curl "https://api.anthropic.com/v1/organizations/tunnels?include_archived=true" \
    -H 'anthropic-version: 2026-10-21' \
    -H 'anthropic-beta: mcp-tunnels-2026-05-19' \
    -H "Authorization: Bearer $ANTHROPIC_API_KEY"
```

Keep in mind that `GET /v1/organizations/tunnels` is deprecated. It works for existing integrations during a migration window and is superseded by `/v1/tunnels` on the Claude API.